**Example of a Claude Code marketplace entry that pulls a plugin from our own npm registry?**

Here is a plugin entry for `marketplace.json`, the file that lists a Claude Code marketplace's plugins:

```json
{
  "name": "formatter",
  "source": {
    "source": "npm",
    "package": "@<SCOPE>/<NAME>",
    "version": "^2.0.0",
    "registry": "https://npm.example.com"
  }
}
```

The word `source` appears twice. The outer `source` is the object that says where the plugin comes from, and the inner `"source": "npm"` names the type. Replace `@<SCOPE>/<NAME>` with your package's name. `"^2.0.0"` is a semver range, and omitting `version` fetches `latest`. The `registry` line is for a package that isn't on the default registry, and its URL must use `https` unless it is the installing user's own default npm registry.